An operations analyst at a logistics firm wants to know which of the company's Claude API memory stores were set up during March 2026. His script currently downloads everything and discards the rows with the wrong dates.

The beta List Memory Stores endpoint (`GET /v1/memory_stores`) can do that narrowing itself through two optional query parameters in date-time format. `created_at[gte]` keeps only stores created at or after the given time, and `created_at[lte]` keeps only stores created at or before it. For March he sets `created_at[gte]` to `2026-03-01T00:00:00Z` and `created_at[lte]` to `2026-03-31T23:59:59Z`.

Both bounds are inclusive, so a store whose creation time equals either boundary is returned. If he later queries consecutive windows that share the same boundary timestamp, a store created at exactly that moment matches both. The request carries the header `anthropic-beta: agent-memory-2026-07-22`.